**No nested model access under managed settings or managed git**

Operators of a Claude Code self-hosted runner who use server-managed settings or Anthropic-managed git got no nested model access after the December 15, 2026 release, version 2.1.348. Marked as breaking, the change restored the behavior found in version 2.1.346 rather than creating a new one. The runner option whose behavior was rolled back is `--nested-model-access`.